Thinking between tool calls needs no beta on Claude models that have no extended thinking: adaptive thinking interleaves there by itself, and sending `interleaved-thinking-2025-05-14` changes nothing. Within Claude Platform's list of thinking types by model, that group is every model other than Claude Haiku 4.5, Claude Opus 4.5, Claude Sonnet 4.6, Claude Opus 4.6, and Claude Mythos Preview. Those models answer with a 400 error when a request asks for extended thinking's `"enabled"` type.